# Registering plugin marketplaces with `extraKnownMarketplaces` in Claude Code

Claude Code users install plugins from marketplaces, and each plugin is identified as `plugin-name@marketplace-name`. The `extraKnownMarketplaces` setting registers additional marketplaces by name, which saves each person from adding them by hand. Placed in a repository's settings, it serves the people who open that repository. Placed in managed settings, it serves everyone those settings reach. Claude Code goes through the list and registers every marketplace that it does not already know.

## Shape of the value

The setting is unset by default. Its value is an object whose keys are marketplace names. Each name maps to an object that holds a `source` object, describing where the marketplace comes from, and optionally a Boolean named `autoUpdate`.

## Where the key can live

All four kinds of settings accept it:

- user settings in `~/.claude/settings.json`
- project settings in `.claude/settings.json`
- local settings in `.claude/settings.local.json`
- managed settings, which an organization deploys

The two files inside a repository carry a condition. Claude Code honors their entries only once you have accepted the workspace trust dialog for that folder. Until then it ignores them and prints no message, and a `-p` run in an untrusted folder behaves the same way.

## Registration is separate from installation

Making a marketplace known does not settle whether its plugins get installed. A different setting, `enabledPlugins`, turns individual plugins on or off. For a plugin that `enabledPlugins` names from a registered marketplace, installation depends on two things: the plugin's source, and which settings file enables it.